**Q: My chat app tweaks the system prompt between turns and replays the history, reasoning included. What decides whether Claude can still use that old reasoning?**

A set of checks called preserved thinking. In the Claude Messages API, the reasoning comes back in thinking blocks, and you return those blocks in `messages` so that Claude keeps its earlier reasoning. Preserved thinking determines whether Claude can use the blocks that you send back from earlier turns.

Your habit of editing is the risky part. Changing the system prompt, the tools or earlier messages can make later thinking blocks invalid, and the preserved thinking rules say which edits are safe.

Send the blocks unchanged, even the empty ones. They're required when you return tool results.